Long coaching chats got expensive, so a running-coach app trims old workout logs out of the history before each request. Since its move to Claude Fable 5.2, some conversations fail partway through with a 400 error.

The app builds the `messages` array itself, and on Claude Fable 5.2 changing earlier content invalidates the `thinking` blocks that come after it. Editing earlier messages, rebuilding `system` or `tools`, and compacting on the client between requests all have this effect. Sending an invalid block back gets a 400 error, unless `prefix_mismatch_behavior` is `"drop_block"`, in which case the API drops the block.

The developer should test the history-building code against `claude-fable-5-2`, fix each `prefix_binding_mismatch` entry that turns up, and keep the history append-only. New turns go on the end, and the earlier workout logs stay as they were sent.